An infrastructure engineer checks dozens of changed config files a day in Claude Code's earlier diff viewer, which `/diff` opens outside fullscreen rendering after the `cc-plugin-diff` mod is disabled in `/plugin`. She wants `o` to open the highlighted file there and nowhere else.

The file list responds to the Select actions, the ones for generic lists, through their default keys and her own `Select` bindings. `select:previous` and `select:next` move between files, and `Enter` opens the selected file's diff through `select:accept`. To change a key for the file list alone, she binds the Select action in a `DiffDialog` block of `~/.claude/keybindings.json`:

```json
{
  "bindings": [
    {
      "context": "DiffDialog",
      "bindings": {
        "o": "select:accept"
      }
    }
  ]
}
```

Before v2.1.283, the file list ignored `Select` bindings.